Anthropic plays no part in controlling access to a self-hosted Claude Managed Agents server. It has no remote access to the server, and none to the server's log. It also issues none of the credentials that the server accepts and holds none of them. An accepted credential is always one that you set or created, one that your identity provider issued, or one that the server generated itself.